A staffing firm sees contractors leave every week. Its security engineer removes them from the company login system promptly, but she worries that a departed person's link between Claude and a work tool could keep working for a while. She also does not want to slow down everyone who stays.

Anthropic addressed this with enterprise-managed authorization for MCP connectors, announced on June 18, 2026. MCP connectors link Claude to work tools through the Model Context Protocol, and under this feature their access runs through the identity provider (IdP). According to Anthropic, checking access with the IdP is frictionless, so admins can shorten access token lifetimes without impacting productivity. With shorter lifetimes in place, a deprovisioned person's connector access expires fast instead of lingering on an old token.